**How many places can supply a channel's configuration?**

Usually three places can supply the values that Claude uses in a Slack channel. The channel itself is nearest, its workspace comes next, and the organization's Slack defaults are broadest. A fourth can exist for code channels (channels started from a parent channel) and for channels shared across an Enterprise Grid. Each of these layers is a "Claude Tag scope". They apply to the settings of the Claude Tag API, which is in beta and open only to Claude Enterprise organizations.